**Timeline of a Data Subject Request**

The compliance-check skill in Anthropic's Legal Productivity Plugin (repository anthropics/knowledge-work-plugins) describes how an individual's request about their personal data moves from receipt to closure. The deadlines below are the skill's figures, and it advises verifying current requirements with authoritative sources.

**On receipt.** Intake runs in four steps: identify the request type, identify the applicable regulation or regulations, verify the requester's identity, and log the request. Verification should be reasonable and proportionate to how sensitive the data is, without demands for excessive documentation.

**Promptly.** GDPR and UK GDPR set no acknowledgment deadline, but prompt acknowledgment is best practice. Brazil's LGPD specifies none either.

**10 business days.** The initial acknowledgment under CCPA/CPRA is due.

**15 days.** The substantive response under LGPD is due, and only limited extensions exist.

**30 days.** GDPR and UK GDPR responses are due. With notice, either can be extended by 60 days.

**45 calendar days.** The CCPA/CPRA response is due, and notice allows 45 more days.

**Producing the response.** The skill sets out six steps:
1. Gather the requester's personal data across systems.
2. Apply any exemptions and document the basis.
3. Fulfill the request, or explain why it cannot be fulfilled in whole or part.
4. Cite the specific legal basis for any full or partial denial.
5. Tell the requester about the right to lodge a complaint with the supervisory authority.
6. Document the response and keep records of the request and the response.